**I want my job scheduler to see how long the Claude API asked us to wait**

*We run the Anthropic Java SDK inside a queue worker. When a call ends in an API error, I'd like to record the `retry-after` header next to the job. Which exception carries it, and do I get a single string?*

Catch `AnthropicServiceException`, the class that every exception for an error response extends, and call `headers()` on it. You get a list: `values("retry-after")` returns all of that header's values.

```java
try {
    client.messages().create(params);
} catch (AnthropicServiceException e) {
    System.out.println(e.headers().values("retry-after"));
}
```

To read a different header from the error response, pass its name to `values(...)`. The SDK also uses `retry-after` itself when it waits between its automatic retries, of which there are up to two by default.